# Organizational Planning in Anthropic's HR Plugin

Anthropic's knowledge-work-plugins repository on GitHub includes a human-resources plugin for people operations. It was designed primarily for Cowork, Anthropic's agentic desktop application, and it also works in Claude Code. The plugin helps with recruiting, onboarding, performance management, policy guidance and compensation analysis.

Part of the plugin consists of skills, meaning domain knowledge that Claude uses automatically when it is relevant. One of them, org-planning, covers headcount planning, org design and team structure optimization. Its instructions are in the file `human-resources/skills/org-planning/SKILL.md`.

The skill divides planning into four dimensions. *Headcount* asks how many people are needed, in what roles, and by when. *Structure* deals with reporting lines, team boundaries and span of control, which is the number of direct reports under a manager. *Sequencing* asks which hires are most critical and what the right order is. *Budget* covers headcount cost modeling and trade-offs.

Three kinds of deliverable are named in the skill. Claude is told to produce org charts in text form, headcount plans with cost modeling, and sequenced hiring roadmaps. The skill also directs Claude to flag structural issues, and it gives two examples: single points of failure and excessive management overhead.